**`headers` for an OAuth access token in the TypeScript Claude Agent SDK**

The `headers` field of a server entry carries an OAuth access token to an OAuth-protected Model Context Protocol (MCP) server, a provider of external tools. The Claude Agent SDK runs no interactive OAuth flow, so your application completes the flow first. In this TypeScript example, `getAccessTokenFromOAuthFlow` is a function that you implement for your OAuth provider.

```typescript
const accessToken = await getAccessTokenFromOAuthFlow();

const options = {
  mcpServers: {
    "oauth-api": {
      type: "http",
      url: "https://api.example.com/mcp",
      headers: {
        Authorization: `Bearer ${accessToken}`
      }
    }
  },
  allowedTools: ["mcp__oauth-api__*"]
};
```